# How data leaves a customer-owned S3 bucket under Enterprise Frontier Safeguards

With customer-owned storage for Enterprise Frontier Safeguards (EFS, in beta), Anthropic works in your Amazon S3 bucket through IAM roles in your account. The bucket keeps object versions, so a deleted object and a permanently removed version are different things.

On Claude Platform, Anthropic removes objects under the `slab/` and `media/` prefixes through the maintenance role. An object under `slab/` is deleted only once everything inside it has passed its retention period. A delete by the maintenance role places a delete marker and leaves the old version in the bucket. The bucket's lifecycle rules finish the job: at least 3 days later they permanently delete the old version, and then they remove the marker.

Under `slab/`, the lifecycle rules are the only thing that can permanently delete a version. Two conditions keep this true: versioning stays on, and the bucket policy retains its `NobodyHardDeletesSlabVersions` statement. That statement denies `s3:DeleteObjectVersion` under `slab/` to every person and every role, including Anthropic's. Anthropic's roles are also unable to alter the bucket policy, the versioning setting or the lifecycle rules.

Other prefixes have no equivalent statement in the bucket policy. The media-erasure role is able to permanently delete object versions under `media/`. The transcripts and review roles can permanently delete Transcripts, Safety Cases, summaries and Safety Notices. Your team's responses are outside what those two roles can permanently delete.

When a bucket uses `safeguards-data/`, everything described here about deletion and version protection holds for the same prefixes beneath `safeguards-data/`.